**Which column headers does the tax-season-organizer skill expect in uploaded CSVs?**

It depends on the file. The tax-season-organizer skill in Anthropic's small-business plugin tells Claude to look for a different set of columns in each of three export types when it reads uploaded CSVs:

- P&L (profit and loss report): `Description`, `Amount`, `Type` (Income / Expense)
- PayPal: `Name`, `Type`, `Amount`, `Date`, `Transaction ID`
- Stripe: `Description`, `Amount`, `Created date`, `Status`

The skill warns that names vary by export, so a given file may label these columns differently. `Amount` is the one column common to all three lists. PayPal's date column is `Date`, whereas Stripe's is `Created date`. In a P&L, `Type` distinguishes Income from Expense.